**`claude_projects`: reading the record**

`claude_projects` is the `product_surface` value that the Claude Compliance API (Claude Enterprise) gives remote sessions running a project's conversation or threads in the new projects experience. Each conversation or thread has one such session or several. An abridged record:

```json
{
  "user": {
    "id": "user_01WxYzAbCdEfGhJkMnPqRsTu",
    "email_address": "user@example.com"
  },
  "agent_id": null,
  "product_surface": "claude_projects",
  "claude_project_id": "chan_01Hq7ZkXw3Tn5vB8mRc2LdPy"
}
```

`user` is the project's owner and `claude_project_id` is the project's ID. Threads running on a user's machine may show up among local sessions too, without any linking field.